**Q: My understanding is that the approver named in the ip-legal takedown warning comes from our own setup, not a generic default. Correct?**

Correct. The ip-legal plugin in anthropics/claude-for-legal keeps a practice profile, written by its cold-start interview, at `~/.claude/plugins/config/claude-for-legal/ip-legal/CLAUDE.md`. When the takedown skill shows its loud gate, the warning that precedes delivery of a DMCA notice, it names the approver found in that profile under Enforcement posture → Approval matrix → the "DMCA takedown (ordinary)" row. The same gate also lists any automatic escalations from the practice profile that the particular matter triggers.